Reviewing code needs only read access, whereas running a test suite requires executing commands. A Claude Agent SDK application can split these jobs between two subagents, which are separate agent instances, and equip each accordingly. The reviewer gets Read, Grep and Glob. The test runner gets Bash, Read and Grep, with Bash providing command execution. Both sets are declared in each definition's `tools` array, shown here in TypeScript:

```typescript
agents: {
  "code-reviewer": {
    description: "Use for quality, security, and maintainability reviews.",
    prompt: "You are a code review specialist.",
    tools: ["Read", "Grep", "Glob"]
  },
  "test-runner": {
    description: "Use for test execution and coverage analysis.",
    prompt: "You are a test execution specialist.",
    tools: ["Bash", "Read", "Grep"]
  }
}
```